**Questions and answers about paying for Claude Max**

*Can I go from the free version of Claude directly to Max?*
Yes. Log in to your Claude account and select "Upgrade to Max." You then choose a usage tier, 5x or 20x, enter your payment information and confirm the subscription.

*My company wants Claude for our department. Should we buy Max?*
Max is a paid plan for individual consumers. For an organization that intends to use Claude with a team, the plans to look at are Team and Enterprise.

*Do I need to renew Max by hand?*
No. Automatic renewal at the end of every billing period is the default setting, and it keeps your access to Max features uninterrupted. Should you decide not to continue, you can cancel the paid plan at any time.

*I prepaid for a year of Claude Pro. Is that money lost if I switch to Max?*
When the balance left on your annual Pro plan exceeds the price of your Max plan, the remaining balance is credited to your account. That credit then goes toward future subscription costs.

*Why did my upgrade cost full price, and why is my renewal date more than a month away?*
Both are normal for people who subscribed through Google Play. There, upgrading means paying the new plan's full price, and whatever value was unused on the previous plan is turned into additional days on the new plan. Those days push the renewal date a few days past a full month. You retain the value of your remaining time, but it never appears as a discounted charge.